Fatima, an epidemiologist, is working through a long series of analyses in a Claude chat. Claude keeps pausing to ask whether it may run code, and she would like fewer interruptions.

The prompts are part of running an analysis with Claude Science, a set of plugins and interactive viewers for analyzing data and exploring results in Claude. When Claude asks before running code, Fatima checks the code and approves it.

How often Claude asks depends on the permission setting in the message box. Changing it from **Manual** to **Auto** makes Claude ask less often. The setting reduces the requests and isn't a promise that none will appear, so if Claude does ask again, Fatima still reads the code and approves it.